# Design note: Claude Code errors addressed to Claude and errors addressed to you

Some Claude Code errors go to Claude instead of appearing as a terminal banner, and they contain the instructions Claude needs to recover.

One example concerns `MEMORY.md`, the index of auto memory, of which only the first 200 lines or 25KB load. When Claude's write leaves the file over a limit, Claude Code hands the error to Claude after the write, and you may come across it only in the transcript. If the write lands near a limit but stays within it, Claude gets a gentler reminder to compact the index. The repair for an oversized index is a rewrite with one line per entry, detail moved into topic files, and stale entries merged or dropped. Let Claude do it, ask for it, or trim the file yourself.

A second example is the Linux-only refusal of a `pkill` command whose pattern would hit Claude Code itself. The message starts with `pkill: refusing to run — this pattern matches the Claude CLI process (PID 12345)` and sits in the Bash tool result. Claude usually changes the command on its own. The two remedies are a tighter pattern, such as the target binary's full path in place of a short substring, and `pkill -P $$` with the pattern, which confines the match to children of the current shell.

A failure of your own message is reported to you. In an agent team, where a lead session works with teammates, you can type `@name` and a message in the lead session. If writing to that teammate's inbox fails, a notification appears: `Couldn't write to @name's inbox — message not sent. Try again.` Your text stays in the prompt box, ready to resend.